**Omitting arguments from Claude Code's `/loop`**

`/loop [interval] [prompt]`, the Claude Code bundled skill that reruns a prompt while the session stays open, accepts either argument being left out. Without an interval, Claude self-paces between iterations. Without a prompt, Claude runs the built-in maintenance prompt or your `loop.md`.

```
/loop check if the deploy finished
/loop 5m
```

The first line omits the interval, and the second omits the prompt.